**Q: I thought instances of the same Zoom App could message each other right away with `postMessage`. Why is nothing arriving?**

The instances have to be connected before messages get through. In the Zoom Apps SDK, a `postMessage` that is never received means the app instances are not connected, according to the troubleshooting guide in the Zoom plugin from Anthropic's knowledge-work-plugins repository. The order matters: call `connect()` first, wait for `onConnect`, and send with `postMessage` after that. Calling `connect()` is only the first half of the fix, because the guide also says to wait for `onConnect`. Check your code for a `postMessage` call that runs without `connect()` or before `onConnect` has fired.